Custom Skills on Claude Platform are Agent Skills (folders of instructions, scripts and resources) that you upload yourself, and their access scope is the whole workspace that receives the upload. They are not tied to an end user, a conversation or a session. Any API key with access to that workspace is able to read, use and delete each custom Skill stored there.